**If I deny a Claude Enterprise member's request for more usage, how long until they can ask again?**

There is no waiting period; they can send a new request right away. In the Claude Enterprise Spend Limits API, a spend limit increase request has one of three `status` values: `pending`, `approved`, or `denied`. Only a `pending` request blocks a new one, and each member has at most one `pending` request at a time.

Both `approved` and `denied` are terminal, so a request that reaches either state stays there. When a denied member asks again by clicking **Request more usage** in claude.ai, you get a new request to review, and the denied one keeps its status.